**Briefing: exact math figures in lesson materials**

The `k12-lesson-plan-creation` skill, published in Anthropic's anthropics/k12-teacher-skills repository, sets rules for math figures in its file `rendering/claude-artifact.md`. They cover any figure that has to be exact, with ticks on the lines, labels that don't collide and true size on paper.

**Method.** Claude writes and runs a short Python script each time instead of drawing by hand in HTML. The script uses matplotlib when the sandbox has it, since that library lays out axes, ticks, labels and charts and writes both formats:

```python
fig.savefig("figure.svg")
fig.savefig("figure.png")
```

Without matplotlib, the script writes plain SVG from the standard library. Size is set in inches, through `figsize` or at 96 px per inch in SVG, so the figure prints at true size. A figure is drawn once and reused wherever it appears.

**Figures worth drawing this way.**
- Coordinate planes, blank or with a plotted line, points, or a polygon and its reflected image
- Number lines with ticks, arrows, marked points or relabeled ticks
- Grid or dot paper
- Bar and line charts, blank or filled in
- Fraction bars
- Clock faces, with or without hands
- Labelled shapes, with side labels, vertex letters, angle arcs, right-angle marks, or a dashed height or diagonal
- Circles showing a radius, diameter or chord
- Angles, drawn as two rays, an arc and the measure

Anything else is assembled from lines, polygons, circles, arcs, dots and text.

**Print rules.** Figures are black on white so that they photocopy. Grid cells are square and no smaller than a quarter inch, so a grid from −8 to 8 needs about 4 inches. A number line that students mark runs most of the page's width, and any figure students plot or mark on is left blank.